**`Memories.Delete` for Bedrock memory stores (Anthropic Go SDK, beta)**

`client.Beta.Bedrock.MemoryStores.Memories.Delete` deletes a memory from a Bedrock memory store. This beta method of the Anthropic Go SDK sends `DELETE /v1/memory_stores/{memory_store_id}/memories/{memory_id}`. It takes a context, the memory ID as a string, and an `anthropic.BetaBedrockMemoryStoreMemoryDeleteParams`. Its return values are a pointer to `anthropic.BetaManagedAgentsDeletedMemory` and an `error`.

```go
client.Beta.Bedrock.MemoryStores.Memories.Delete(
    ctx context.Context,
    memoryID string,
    params anthropic.BetaBedrockMemoryStoreMemoryDeleteParams,
) (*anthropic.BetaManagedAgentsDeletedMemory, error)
```